**Giving AWS access to staff who have never opened a terminal**

Marta runs IT for a logistics firm. She wants 300 dispatchers and planners to use Claude through the company's Amazon Bedrock account, and none of them has the AWS CLI installed.

In-app AWS sign-in fits her rollout. It is a feature of Claude Desktop on 3P, the third-party deployment of Claude Desktop, here configured to use Claude models on Amazon Bedrock. Users sign in through AWS IAM Identity Center inside the app. There is no per-device prerequisite, and CloudTrail shows a per-user identity.

Marta turns it on by setting all four `inferenceBedrockSso*` keys, including `inferenceBedrockSsoStartUrl` and `inferenceBedrockSsoRoleName`, in the managed configuration. Each dispatcher then sees a **Sign in with AWS** page at first launch. The set must be complete: with only some of the four keys, in-app sign-in stays off.